# How to move a live conversation onto Claude Fable 5.1

These steps cover a Claude API conversation whose history contains `thinking` blocks, the signed reasoning that a client replays in `messages`.

1. **Change the `model` field and resend the history as it is.** For a conversation begun on Claude Opus 5 or Claude Fable 5, that is the whole upgrade. Claude Fable 5.1 reads both models' thinking, along with that of other earlier models. Expect `input_transformations` to be `[]`, and expect the old blocks in your input token count, because the model receives them.

2. **Focus on edits that affect new turns.** Claude Fable 5.1 runs a prefix check, which verifies that the conversation before a block has not changed. A block from an older model such as Claude Opus 5 holds no conversation record to compare, so an edit placed before it leaves it valid. After a migration from Claude Opus 5, only the turns that Claude Fable 5.1 itself produces can break.

3. **Store every block when you route to an older model for a turn.** That model drops the Claude Fable 5.1 blocks for its request and keeps its own. If the history stays intact, returning to Claude Fable 5.1 restores everything: the early blocks, the older model's block and the later ones are all read, and the foreign turn between them does no harm to the chain.

4. **Check the reader list when the conversation began on Claude Opus 5.5.** Claude Fable 5.1 reads Claude Opus 5.5's thinking, so this move keeps the reasoning. The other readers are Claude Mythos 5.1, Claude Fable 5.2, Claude Mythos 5.2, Claude Opus 5.6 and Claude Sonnet 5.6, on every platform that offers both models. Any other destination model gets those blocks dropped with the reason `model_binding_mismatch`, and the request still returns 200.